The Mobbin plugin in the Claude marketplace includes the Mobbin MCP and a redesign skill. MCP stands for Model Context Protocol, and a skill is a capability packaged for an AI agent. According to the plugin's listing, the redesign skill reworks a user's screen from patterns that real apps ship. The redesign is done in the user's own design system, and it comes with the references behind every change.